A developer at a consulting firm keeps a spreadsheet that maps each claude.ai project to the department paying for it, and she rebuilds it by hand whenever finance asks who spent what. The firm runs on Claude Enterprise.

Project tags fit this job. A project tag is a label on a claude.ai project, made of a tag key such as `cost_code` and a value such as `CC-4410`. Reports group Claude Enterprise usage and cost by those values, and the Admin API lets the firm's own systems set them.

The Admin API for project tags is in beta, with the beta header `ce-project-tags-2026-10-09`, and it's available to eligible Claude Enterprise organizations. She should confirm that her firm is eligible before writing the integration. A Claude Console organization would take a different route, breaking down cost by workspace with the Usage and Cost Analytics API.